**Over SSH, Claude Code shows `~~old text~~` with the tildes visible instead of crossing it out. My terminal definitely supports strikethrough!**

Claude Code probably can't tell that it does. When it fails to auto-detect a terminal, it prints the literal `~~` markers in Claude's responses rather than striking the text through. An SSH connection that doesn't forward `TERM_PROGRAM` is one such case. Override the detection in the shell where you run Claude Code:

```bash
export CLAUDE_CODE_FORCE_STRIKETHROUGH=1
claude
```

With `CLAUDE_CODE_FORCE_STRIKETHROUGH` at `1`, `~~text~~` is rendered as strikethrough. The variable is intended for terminals like yours, which support the style but go unrecognized.